**Scope or tenant comes back `null` or missing**

You sent `tickets:read` as the scope while adding a vault credential to self-hosted Claude Managed Agents, but the reply has a `null` scope or none at all. The fix is to remove that credential by deleting it and then create it anew. A tenant that was sent but not returned calls for the same action. This response check is the last step in giving an agent a `wag` credential for workload authorization grants, which are in beta.